**Calculating a monthly bill for Claude Fable 5, step by step**

Suppose a nightly job sends 40 million input tokens to Claude Fable 5 each month and receives 6 million output tokens. Prices are quoted per MTok, meaning per million tokens.

*Step 1: base cost.* Claude Fable 5 charges $10 / MTok for input and $50 / MTok for output, so the month costs $400 + $300 = $700.

*Step 2: batching.* Batch API requests are 50% off on input and output, which brings the same work to $350.

*Step 3: prompt caching.* On Claude Fable 5, a 5-minute cache write is $12.50 / MTok, a 1-hour cache write is $20 / MTok, and a cache read is $1 / MTok. The read rate belongs to this model only as a figure: it is 10% of base input here, while Claude Fable 5.2 reads cost 2.5% of base input. Both batch discounts and prompt caching rates appear in the full price list on the Pricing page, platform.claude.com/docs/en/about-claude/pricing, which is where to take rates for any other Claude model.

*Step 4: label the estimate.* Record the exact model, `claude-fable-5` on the Claude API. Claude Platform naming includes model IDs, aliases and pinned snapshots, and the "Model IDs and versioning" page at platform.claude.com/docs/en/about-claude/models/model-ids-and-versions explains how they work.

*Step 5: set the horizon.* Claude Fable 5 is Active (legacy), with retirement not sooner than June 9, 2027. Before extending the forecast, confirm its lifecycle status and retirement commitment on the "Model deprecations" page, platform.claude.com/docs/en/about-claude/model-deprecations, which lists every Claude model.

At identical token counts, Claude Fable 5.2 ($8 / $40) would cost $320 + $240 = $560 before any discount.